Distances of 0.71 and 0.72 separated the two best matches for a question about what the software engineering dept did last year. The smaller figure, which marks the more similar chunk, belonged to "Section 2: Software Engineering", while the report's Methodology section took the 0.72. These results come from searching the fictional report.md in the RAG (retrieval-augmented generation) example of Claude Academy's "Building with the Claude API" course.